**A quiet test in a DM returns 403**

Not wanting to clutter a team channel, developer Aisha tests her new internal-API proxy in a direct message with `@Claude`. Claude reports HTTP 403 with a reason beginning:

```text
request blocked: federated connections work only in agent sessions
```

The cause is where she tested. Claude Tag federated connections, including gateways, work only in agent sessions, such as a Slack channel, where Claude has its own identity for that channel. A direct message with `@Claude` is a personal session, which runs under a person's own account, so the request is blocked.

Aisha fixes the test by opening a Slack channel where the gateway's connection applies, starting a new thread, and repeating the request there.